Features that have not yet entered Claude's standard API can still be used, and the means of access is a beta header. Domain filtering for Claude's web tools gives a concrete case. Setting `allowed_domains` or `blocked_domains` on a Messages API tool is already Available, while setting them on a Managed Agents toolset is in Beta. Only the second usage has a required header, and its value is `managed-agents-2026-04-01`.